**I want to catch every moment a connector gets added to our Claude Enterprise organization after members request it. Which event do I watch?**

Watch `mcp_server_created` in the Activity Feed. It's recorded on both routes: when an approval by an Enterprise Admin API key adds the connector, and when an owner adds it in claude.ai. The second route matters because adding the connector is how an owner approves a request, and that normally records only `mcp_server_created`. A monitor listening solely for `admin_connector_request_resolved` with `decision` of `approved` would therefore normally miss owner approvals. Key approvals go through the Connectors API, which is in beta and unavailable with HIPAA readiness enabled. Your feed key needs `read:compliance_activities` or `read:org_audit`.